# Troubleshooting: an allowed tool still reaches `canUseTool`

**Symptom.** In a Claude Agent SDK app, a tool is listed in `allowedTools` (Python: `allowed_tools`), yet its calls still arrive at the `canUseTool` callback, the function that decides calls needing approval.

**Cause.** Some calls can't be approved by any allow rule. Check whether the call is a file-reading tool's read from a network path or belongs to one of the groups below. In `dontAsk` mode, Claude Code denies most of these without calling the callback. The fixes apply to the other permission modes.

1. **Interactive and organization-gated tools.** This group is `AskUserQuestion`, MCP tools marked `_meta["anthropic/requiresUserInteraction"]` (an annotation that requires Claude Code v2.1.199 or later), and connector tools your organization set to `ask`. Answer them in the callback. A connector call can be recognized by its reason, `Your organization requires approval for this tool`.
2. **Custom tools marked `always_ask`.** In the TypeScript SDK this is a custom tool's `permission_policy`. Decide the call in the callback, or change the policy mid-session so the calls stop arriving. In `auto`, `plan` and `bypassPermissions` mode, some of these calls can be approved before the callback runs.
3. **`RemoteTrigger` calls that create, change or run a cloud scheduled task.** Allow or deny each one that arrives. `bypassPermissions` mode approves them ahead of the callback, and auto mode's classifier can do the same.
4. **Recognized `rm` and `rmdir` removals of a critical path**, such as `rm -rf ~`. The permission mode determines whether the removal is asked about or denied. Allow or deny each one that gets as far as the callback.